**Pairing session: changing the brief halfway through**

Two developers were building a report generator on Claude Managed Agents (beta) with the Python SDK. The junior one began by asking where the rubric went in this call:

```python
session = client.beta.sessions.create(
    agent=AGENT_ID,
    environment_id=ENVIRONMENT_ID,
    title="Quarterly churn report",
)
```

Her colleague said that it went nowhere in that call. An outcome, the pairing of a task description with a rubric that a grader scores, is always sent as a `user.define_outcome` event. The names `outcome`, `rubric` and `description` are not fields of `sessions.create()`.

They sent the event and the agent started. Shortly afterwards the requirements changed from a written report to a spreadsheet. She proposed discarding the session. He suggested `user.interrupt` instead: it pauses the current outcome, marks it `result: "interrupted"` and leaves the session `idle`. He added one check, which was that the session must not be paused at its budget, because an interrupt sent then is accepted and ignored and the outcome stays active. Their session was mid-iteration, so the interrupt took effect.

She asked whether an interrupted session was spent. It is not. `interrupted` counts as a terminal result, and after any terminal result the session can be reused, either for ordinary conversation or for another outcome. They waited for the `span.outcome_evaluation_end` carrying `interrupted` and then sent a second `user.define_outcome` that described the spreadsheet, with the earlier history still in place. When that outcome came back `satisfied`, she used the same session once more, sending a plain `user.message` to ask how the churn figures had been grouped.